**Q: Our identity provider issues tokens that last a full day. Will an Anthropic federation issuer accept those, or do I need to change something in Terraform?**

You need to raise `max_jwt_lifetime_seconds`. On the `anthropic_federation_issuer` resource of the Anthropic Terraform provider, this optional number caps the spread between `iat` (issued at) and `exp` (expiry) for that issuer's assertions. It defaults to 3600 seconds (1 hour) and accepts 1 to 176400 seconds, which is up to 49 hours. This example sets the maximum:

```terraform
resource "anthropic_federation_issuer" "example_federation_issuer" {
  issuer_url               = "https://token.actions.githubusercontent.com"
  name                     = "github-actions"
  max_jwt_lifetime_seconds = 176400
}
```

Check your tokens' claims as well: assertions must carry both `iat` and `exp`, and a missing `iat` is rejected.